While editing code, Priya restarts her development server constantly and worries about losing her test conversations. Once, she restarts in the middle of a research question and the browser reports a network error.

The Chat SDK × Claude Managed Agents quickstart in anthropics/claude-quickstarts keeps its state in the Managed Agents sessions API, so a restart costs nothing:

```
npm run dev
```

The sidebar and every transcript come back afterwards. A turn in flight at the moment of restart is the exception. The server holds a response open for the length of each turn, and that held response dies with the process, which produces the network error Priya saw. The Managed Agents session finishes the turn server-side anyway. When she reopens the chat from the sidebar, the replies are there.